Bare `limited` networking, meaning the mode is set and no other networking field is, allows zero hosts in a Claude Managed Agents (beta) cloud environment. Session attachments are unaffected: files, memory stores and GitHub repositories remain available. A sandbox request on port 80 or 443 that is refused because its host is not allowed receives a 403, and that response names the blocked host.